**`fast_mode_disabled_reason` on result and init messages**

`fast_mode_disabled_reason` is a field in the Claude Agent SDK for TypeScript that version 0.3.219 added to two kinds of messages: result messages and init messages. It exists so that an SDK host, the application running the session, can explain why fast mode is off. A host can read it from either message type.